Porting an agent from the Messages API to Managed Agents changes the status of its reasoning between tool calls. What was a default in the first product becomes permanent in the second, where Managed Agents sets adaptive thinking. Both products deliver this reasoning as a part of adaptive thinking. Its name on Claude Platform is interleaved thinking: on by default in the Messages API, always on in Managed Agents.